**Q: When Anthropic says Claude on Google Cloud has "safety at every layer," I assume that only refers to the models being safety-focused. Is that all it means?**

A: No, the phrase covers more than the models. Anthropic uses "Safety at every layer" to describe a combination of contributions from both companies. Anthropic supplies its safety-focused models, and Google Cloud supplies its infrastructure, unified governance, and security controls. Claude on Google Cloud, the offering for running Claude models on Google Cloud, brings those pieces together. In Anthropic's description, then, safety includes the platform on which Claude runs and how it is governed and secured, along with the model itself.